Client-side tool results on the Claude Platform gained support for citable documents on September 3, 2025. After that launch, the result returned by a client-side tool could carry a document that Claude was able to cite. A tool that retrieved a product manual for Claude, for instance, could return that manual in its tool result as a citable document.